**Q: First day with the Claude API! One test gave me a 404, and another, where I opened the chat with a greeting from the assistant, gave a 400. What did I do wrong?**

These are probably two separate mistakes. A misspelled model ID produces a 404, so compare your `model` value with a valid ID such as `claude-opus-5-6`. The 400 comes from message order: the first entry in `messages` must have the role `user`, and starting with `assistant` is rejected. This body avoids both problems:

```json
{
  "model": "claude-opus-5-6",
  "max_tokens": 1024,
  "messages": [{ "role": "user", "content": "Hello" }]
}
```